The organization default model in Claude Enterprise is the model that new conversations start on, on every surface that supports it, and it holds through model releases until someone changes it. The same default can resolve to different models depending on the surface, a surface being a place members use Claude such as Claude chat, Claude Cowork or Claude Code. Where the chosen model isn't available in a product, that product falls back to Anthropic's recommendation.